**Computer use: purpose and prerequisite**

On the Claude API, computer use is the capability that gives Claude three channels into a desktop: screenshots for seeing what is displayed, a mouse for pointing and clicking, and a keyboard for entering text. The tool comes with a requirement about where that desktop lives. It must be a sandboxed computing environment, for example a dedicated virtual machine or a container, set up with minimal privileges.